Administrators preparing Claude Code for Claude Enterprise's HIPAA configuration may want managed settings that go beyond sign-in and provider rules. A more complete `managed-settings.json`, covering local data retention, credential protections, a network allowlist, and sandboxing, is published as an example on GitHub. Look in the `examples/settings` folder of the `anthropics/claude-code` repository (https://github.com/anthropics/claude-code/tree/main/examples/settings) for `settings-hipaa.json` and its companion, `README-hipaa.md`.